**When corporate-legal output feels off after a short setup**

Output that seems wrong after an abbreviated setup usually traces back to a default setting that needs tuning, and the skill producing it is meant to say which one. Three settings are named as running on "sensible defaults" at that stage: materiality thresholds, the format of disclosure schedules and the format of board minutes. Claude passes this on to the user at the end of the quick start path in the cold-start-interview skill, the setup interview of the corporate-legal plugin in Anthropic's anthropics/claude-for-legal GitHub repository.